Where do an agent's packaged scripts end up on my machine, and why do they run on one host but not the other? A developer of a sheet-music transposer faces this after comparing two workers. One uses the Python SDK. The other fetches the files with a short program she wrote, and there the scripts refuse to execute.

In a self-hosted Claude Managed Agents sandbox, skills attached to the agent are stored by Anthropic and copied into `{workdir}/skills/<name>/` before tool calls begin. With `workdir="/workspace"`, a skill named `transpose` lands in `/workspace/skills/transpose/`. `AgentToolContext` performs the download when it receives both `client` and `session_id`. The SDK and the `ant` CLI mark downloaded skill files executable automatically. A home-made downloader gets no such help, so she either sets the permissions herself or lets `AgentToolContext(workdir=, client=, session_id=)` handle the download.